An online course platform generates written feedback on student essays in bulk. Its developer submitted a large set of requests for background processing, and the Java scheduler flagged the job as stuck after ten minutes. The product manager also wants to know what turnaround to promise instructors.

Timing on the Message Batches API gives both answers. This API handles Messages API requests asynchronously, and most batches complete within 1 hour. The maximum processing time is 24 hours.

A batch that is still running after ten minutes is inside the normal range, so the scheduler's alarm is set too early. The platform can tell instructors that feedback usually arrives within an hour, while planning deadlines around the 24-hour ceiling. In the Java SDK, the scheduler can check the real state with `client.messages().batches().retrieve(batch.id())` and wait for `MessageBatch.ProcessingStatus.ENDED`.